**Q: When I create a plugin for my organization through the Claude API, I upload the files in that same request, correct? There's no separate step for version one?**

Correct. Create Plugin, one of the Claude API's beta Organization endpoints, creates an organization-owned Plugin and its first version together, by uploading that version's files:

```
POST /v1/organizations/plugins
```

To look at the Plugin afterwards, use Get Plugin, which retrieves a Plugin by ID:

```
GET /v1/organizations/plugins/{plugin_id}
```

A separate endpoint, `POST /v1/organizations/plugins/{plugin_id}/versions`, adds further versions to an organization-owned Plugin that already exists. The first version comes from the Create Plugin call itself.